Tomás builds a dashboard for a real estate agency that pulls agents' Zoom meetings. Requests that worked an hour ago now come back refused with status 401, and he is unsure whether he has to bother the agents.

The token lifecycle guide in the Zoom plugin's OAuth skill (a partner-built plugin in Anthropic's knowledge-work-plugins repository) says a 401 Unauthorized response means the access token is expired or invalid. The access token authenticates API requests and lasts 1 hour in all Zoom OAuth flows.

The fix depends on what the app holds. If a refresh token is available, the app refreshes and gets a new access token without involving the user. User OAuth and Device Flow have refresh tokens, while S2S OAuth and Chatbot do not. If no refresh token is available, the guide's action is to re-authorize.